**Stopping Claude Code from changing the terminal title**

Claude Code automatically updates your terminal's title from the context of the conversation. If you don't want that, set the environment variable `CLAUDE_CODE_DISABLE_TERMINAL_TITLE` to `1`. Be aware of two side effects that come with it: the background small/fast-model request that produces a session title no longer runs, and status reports to the terminal stop. In `~/.claude/settings.json`:

```json
{
  "env": {
    "CLAUDE_CODE_DISABLE_TERMINAL_TITLE": "1"
  }
}
```